**Which cash flow statement tie-outs does audit-xls run?**

The audit-xls skill, in the earnings-reviewer plugin of anthropics/financial-services, has Claude run five cash flow statement tests at model scope (the whole-workbook audit):

1. Cash tie-out: ending cash on the cash flow statement equals balance sheet cash in every period.
2. Sums: CFO + CFI + CFF (operating, investing and financing cash flows) equals the change in cash.
3. D&A (depreciation and amortization) on the cash flow statement equals D&A on the income statement.
4. CapEx on the cash flow statement matches the PP&E (property, plant and equipment) rollforward on the balance sheet.
5. The signs of working capital changes match balance sheet movements in accounts receivable (AR), accounts payable (AP) and inventory.